A user who has been correcting the same behaviors, or getting frustrated by them, can have the recent conversation analyzed to find those behaviors. Someone who already knows the rule they want can state it outright instead, as in "Don't use console.log in TypeScript files". One command in Anthropic's hookify plugin covers both cases: typed bare, `/hookify` performs the conversation analysis, and typed with text after it, as in `/hookify Don't use console.log in TypeScript files`, it builds a rule from that instruction.